**Q: Opposing counsel sent us a settlement offer. It's only an offer and nothing is accepted, so I assume the litigation-legal plugin's `/matter-update` skill won't raise materiality yet?**

That assumption is mistaken. In Anthropic's litigation-legal plugin, `/matter-update` treats a settlement offer, whether made or received, as a strategy event, and strategy events always trigger the skill's materiality prompt. The prompt says that settlement activity often triggers materiality reclassification and shows the current value of the matter's `materiality` field. It then gives the test: "If the offer, counter, or acceptance moves exposure or shifts from contested to probable-and-estimable, reclassify." An offer or a counter can therefore be grounds for reclassifying, just as an acceptance can, provided that it moves exposure or causes that shift.